**Deep nesting with no line number in a Claude Code mod error**

Sometimes a single file in a mod's hooks module is nested deeply enough that Claude Code exhausts its stack just reading it. The error identifies the file but offers no line and no hint about which kind of code is responsible, so the search is manual: locate the most heavily nested part and flatten it, or pass the job to the author if you only installed the mod. The `hooks module did not load:` line then ends with `code nested too deep to scan (the parser stopped: <message>)` or `the engine ran out of stack loading the file (code nested too deep): <message>`.